**Legal is asking me a yes-or-no question: could the person who lifted our MCP tunnel connect token in Claude Enterprise have seen what was inside the requests?**

Not with the token alone. A connect token is the credential that a cluster or host uses to connect to the tunnel, and whoever copies one can take requests meant for your MCP servers, which can then fail. Reading them isn't possible with only the token.

Once an Owner revokes it, that interference lasts only until the token's open connections end: within about 5 minutes, or within 1 hour during an outage of Anthropic's token check. Qualify the "no" if something else could also be exposed, such as stored keys, a host or an Owner's account. Check those against the cases for a compromised MCP tunnel.